`anthropic.ThinkingConfigParamOfEnabled(N)` has no adaptive counterpart in the Anthropic Go SDK. The function builds budget-based thinking, where Claude's internal reasoning gets a token budget `N`, and it is the method for older Claude API models. A function named `ThinkingConfigParamOfAdaptive` is not part of the SDK. Adaptive thinking, the mode recommended for Claude 4.6+ models, is written as a struct literal of the union type instead:

```go
adaptive := anthropic.ThinkingConfigAdaptiveParam{Display: anthropic.ThinkingConfigAdaptiveDisplaySummarized}
thinking := anthropic.ThinkingConfigParamUnion{OfAdaptive: &adaptive}
```